**Q: My listener process crashed halfway through a Claude Managed Agents session. Have I lost what it missed?**

No. The Managed Agents service keeps the event history for a session, and your application can fetch it in full. Events are the messages exchanged between your application and the agent (user turns, tool results, status updates), so the stored history lets you see what took place while the listener was down.

Sessions in Claude Managed Agents (beta) are stateful in other ways too. A session has a persistent filesystem and keeps its conversation history across multiple interactions, so earlier turns and the files Claude worked on carry over to your next message. Transcripts persist until you delete them.